An ordering assistant for a wholesale flower market is about to get a new workspace, and its developer wants one Python script that puts the workspace under a key the company made in AWS KMS.

On Claude Platform this is a customer-managed encryption key (CMEK), and the Admin API handles it in three calls: create, validate, attach. The client needs an `org:admin` access token in `ANTHROPIC_AUTH_TOKEN`, with `ANTHROPIC_API_KEY` unset.

```python
import anthropic

client = anthropic.Anthropic()

external_key = client.organization.external_keys.create(
    display_name="<friendly-name>",
    geo="us",
    provider_config={"type": "aws", "kms_arn": "<key-arn>"},
)

validation = client.organization.external_keys.validate(external_key.id)

if validation.status == "success":
    client.organization.workspaces.update(
        "<workspace-id>", external_key_id=external_key.id
    )
```

The `workspaces.update` call deserves a pause, because attaching a key can't be undone. If that key is later deleted, Anthropic can't recover the data it protects.